**Quickest way to check from Python whether a Claude call touched the prompt cache?**

Print the usage object that comes back with the message. In the Anthropic Python SDK, `response.usage.model_dump_json()` renders it as JSON:

```python
client = anthropic.Anthropic()

response = client.messages.create(
    model="claude-opus-5-6",
    max_tokens=1024,
    system=[
        {
            "type": "text",
            "text": "...long system prompt",
            "cache_control": {"type": "ephemeral"},
        }
    ],
    messages=[{"role": "user", "content": "Summarize the main points."}],
)
print(response.usage.model_dump_json())
```

Look at three fields. `cache_creation_input_tokens` counts tokens written to the cache, `cache_read_input_tokens` counts tokens read from it, and `input_tokens` here covers just the uncached user message. Run the call twice within the default 5-minute lifetime: when caching works, the system prompt's tokens show up as a write the first time and as a read the second time.